A logistics company runs its dispatch agents on a self-hosted Claude Managed Agents server and wants staff to use the work accounts they already have. The platform engineer has been searching for an environment variable that names the company's identity provider and cannot find one.

No such variable exists. Single sign-on on the self-hosted server is configured with `auth.issuers`, which can be set only in the server's YAML settings file. It lists the OpenID Connect issuers whose tokens the server accepts, and it has no default.

Every entry must carry three fields: `name`, `issuer_url` and `audiences`. It also needs `roles`, `default_role`, or both, to give callers a role.

```yaml
auth:
  issuers:
    - name: corporate
      issuer_url: https://login.example.com
      audiences: [dispatch-agents]
      roles:
        - group: dispatch-engineers
          role: developer
```

With Docker Compose the file is `compose.config.yaml`. On Kubernetes it is the `server.config` value of the server Helm chart. Restart the servers after the edit.